Registration for Zoom cloud recordings spans five endpoints in the Zoom plugin's granular scopes reference, held in Anthropic's knowledge-work-plugins repository. Getting the registration questions takes `cloud_recording:read:registration_questions`, and editing them takes `cloud_recording:update:registration_questions`. The other three concern registrants: changing a registrant's status needs `cloud_recording:update:registrant_status`, listing registrants needs `cloud_recording:read:list_recording_registrants`, and adding one needs `cloud_recording:write:recording_registrant`. Every one of these granular OAuth scopes also has an `:admin` form and a `:master` form.